An enterprise architect has been asked to build one assistant for marketing and another for sales, and he worries that each will keep its own facts and its own wiring to company systems. He looks for a firm that avoided this split. Cox Communications offers an example, described in Anthropic's June 29, 2026 case study. Cox's "ami" suite is a family of agents running on Claude through Amazon Bedrock, including CAMI for marketing content and SAMI for sales. The design has two common elements. All the agents share one knowledge base, and all of them connect to Cox's tools through the Model Context Protocol (MCP). The campaign work, the seller's preparation and the order-fulfillment help therefore draw on the same knowledge and use the same protocol to reach Cox's tools.